A cardiologist running a trial site owns $60,000 of stock in the sponsoring company and earns $10,000 a year from it for lectures unrelated to the study. She asks which of these she must declare.

Anthropic's clinical-trial-protocol skill, in the anthropics/healthcare repository, lists four disclosable financial interests for clinical investigators. The first is compensation where any payment is tied to study outcome. The second is a proprietary interest in the product: patent, trademark, copyright or licensing. The third is equity interest in the sponsor exceeding $50,000. The fourth is significant payments of other sorts exceeding $25,000 annually for services not directly related to the study.

By those figures her stock is disclosable, since $60,000 exceeds $50,000, while her lecture fees fall below the $25,000 threshold. The skill's protocols are preliminary and are not legal or regulatory advice.